**SHA-256 fingerprint of `ca.crt` as proof of a correct upload**

The SHA-256 fingerprint of `ca.crt` shows whether an Owner added the right certificate authority (CA) file to a Claude Enterprise MCP tunnel. Print it in the directory that holds the file:

```bash
openssl x509 -in ca.crt -noout -fingerprint -sha256 | cut -d= -f2 | tr -d : | tr A-F a-f
```

Compare the output with the full fingerprint that the Owner copies from the row just added. If they differ, the Owner revokes only that row and adds the file again. Revoking a CA that is in use makes requests fail.